**Q: I assumed every tool my Claude agent uses has to be code I write and host. Do I need to build my own web search?**

You don't have to. Anthropic offers built-in tools on the Claude Platform, including web search, code execution and web fetch. They run on Anthropic's infrastructure, so they extend an agent beyond your own code without your hosting them. An agent that needs to search the web can use the built-in web search tool, and one that needs to run code can use code execution. The Claude Academy course Claude Platform 101 covers these tools in its middle part, alongside Skills and MCP servers.